A video-editing startup discovers that a contractor who left last month is still a member of its Claude Console organization. The offboarding script sent the removal request, swallowed all errors, and logged "done."

When automating with the Claude Platform Admin API, check that each request that removes access succeeds. A failed request leaves the access in place, so a silent failure means the person stays in. This Python SDK call removes a member and prints the returned ID:

```python
client = anthropic.Anthropic()

removed_user = client.organization.users.remove("user_01WxYzAbCdEfGhJkMnPqRsTu")

print(f"id: {removed_user.id}")
```

The script should record the offboarding as complete only after the request succeeds, and alert someone otherwise. The credential also needs attention: in a Claude Console organization, set `ANTHROPIC_AUTH_TOKEN` to an `org:admin` access token and unset `ANTHROPIC_API_KEY`, since the SDK sends the API key when both are set.